Showing Claude an image in VS Code can be as simple as pasting it where you type your message, in the Claude Code extension's prompt box at the bottom of the chat panel. The other way to include an attachment goes through a button on that same box: click **+**, then choose the entry named **Attach file**.